To stop typos in a medication reconciliation tool, a developer generates a JSON schema per patient: the patient's name as a fixed value and their prescriptions as the allowed choices. He passes it to the Claude API with structured outputs.

That trick must go. With structured outputs or tools using `strict: true`, schemas are compiled into grammars cached separately from messages, without the same protections. Protected health information (PHI) must not appear in JSON schema definitions, and the restriction applies to:

* Property names
* `enum` values
* `const` values
* `pattern` regular expressions

The per-patient schema breaks the rule through `const` and `enum`. He should use one generic schema for all patients, supply the name and prescription list in the prompt, and check the returned values in his own code. Patient-specific information should appear only in message content, where HIPAA safeguards protect it.